**Changed our firewall rules. How do I re-run the GitHub Enterprise Server connection check for Claude Code?**

Go to **Organization settings > Git providers** on claude.ai, open the **More options** menu for the GitHub Enterprise Server (GHES) connection, and select **Test connection**. The page is here:

```text
https://claude.ai/admin-settings/source-control#github-enterprise
```

Re-testing is useful after either message about the second test, which connects the way Anthropic-hosted cloud sessions do. After `Connection test passed, but a second test failed.`, make sure a firewalled instance allows all of Anthropic's outbound IP addresses before testing again. After `Connection test passed, but a second test could not run.`, wait a few minutes first. Connecting GHES to Claude Code is supported on Team and Enterprise plans.